Telemetry destinations in the Claude API's beta Telemetry Destinations endpoints are OpenTelemetry destinations that an organization registers, and each one covers some set of the organization's workspaces. Coverage is not exclusive: several destinations can cover the same workspace. Every destination that covers a workspace receives that workspace's spans, on the condition that the destination is enabled. A destination's state, enabled or disabled, decides whether it receives deliveries.